**Q: MCP Inspector CLI in CI against an OAuth-protected server. How do I stop it from kicking off a login flow when there's no token?**

Add `--stored-auth-only`. With that flag, the MCP Inspector CLI fails fast when the token is missing instead of starting interactive OAuth.

The Inspector's normal behavior with a protected HTTP server is to run the OAuth flow when the server answers `401` and then retry the connection. That needs no advance setup when you are at the keyboard, but a CI job should report the missing token right away. For this reason, the recommended CI check of a Model Context Protocol server combines `--stored-auth-only` with `--format json` and pipes the output to `jq -e` for the assertion.